Prompt caching with Claude reduced Notion's costs by 90% and its latency by up to 85%, according to Anthropic's case study of the company. Notion co-founder Simon Last described the effect this way: "Prompt caching makes Notion AI faster and cheaper, all while maintaining quality. This enables us to create a more responsive user experience for our customers."